**Claude skills catalog**

The Claude skills catalog is Anthropic's public catalog of skills for Claude. Its entries are community-contributed. Anthropic's guide to Claude for the financial industry includes the catalog among its getting-started resources and describes it as useful for finding pre-built skills before a user or firm authors skills of its own.